**Our org lives on Claude Platform on AWS. Which role do I need to get to the Platform Zero Data Retention terms, and which button am I hunting for?**

You need the **Admin** role. Sign in to the Claude Console from AWS with that role, go to the Grants or Programs page at https://platform.claude.com/settings/grants, and click **Open Verification Portal**. Inside the portal, the terms appear under **Programs**, where an admin of the organization that creates your user profiles accepts them. Before that click, make sure you've read Anthropic's guidance on separating eligible traffic, since early acceptance can give zero data retention (ZDR) to customers who aren't eligible. Should the terms be missing from the portal, ask your account team before going on.